A staff member who sets up lecture halls has an idea for software to run the room equipment but has never written Python. She assumes AI coding tools are meant for programmers. Jeff Rubin, Chief Digital Officer at Syracuse University, described a case that ran against that assumption. He said it was not just developers using Claude Code after Syracuse turned it on as a pilot for IT staff. One of the university's classroom development people, who doesn't know Python, shut his conference room door and started a Claude Code session to prototype control system software. That happened one week after Claude Code was turned on. Rubin said it was the kind of thing that makes you think: "Okay, this is real."